To give an agent or a large language model application GenAI tracing, the Domino Data Lab plugin in the Claude marketplace adds Domino SDK imports, `DominoRun` context, and decorators written like this:

```
@add_tracing
```

All three additions are made by a single command in the plugin, which is named `/domino-trace-setup`.